Before querying `/v1/compliance/activities` in Anthropic's Compliance API, check what the key is permitted to do. A key shaped like `sk-ant-admin01-...` is an Admin API key, and one shaped like `sk-ant-api01-...` is the form a Compliance Access Key takes. Either kind is able to call the Activity Feed, provided the chosen key carries the required scope, which is named `read:compliance_activities`.